The `slack-messaging` skill, part of the partner-built Slack plugin in anthropics/knowledge-work-plugins, begins its message structure guidelines with "Lead with the point." It advises putting the most important information in the first line of a Slack message. The reason it gives is that many people read Slack on mobile or in notifications, where only the first line shows.